`promptfooconfig.yaml` is the Promptfoo configuration file for the Text-to-SQL with Claude cookbook, and it ships already initialized in the cookbook's `evaluation` directory in Anthropic's claude-cookbooks repository. Because the file is in place, this example does not require running the initialization command:

```
npx promptfoo@latest init
```